# Troubleshooting a first Claude Code self-hosted environment

These entries cover self-hosted environments, the public beta on Team and Enterprise plans in which runner processes that you deploy execute Claude Code cloud sessions on your own infrastructure.

**The Cloud environments admin page has no New button.**
**Allow self-hosted environments** is still off. Ask an Owner to enable it at https://claude.ai/admin-settings/cloud-environments, and the button appears.

**The runner help command prints general Claude Code help.**

```bash
claude self-hosted-runner --help
```

On a ready host, this prints the runner's usage text with flags such as `--environment-secret-file`. Seeing the output of `claude --help` means that the installed version is older than 2.1.224. Update Claude Code, or, if `claude` runs from a container image, rebuild the image with 2.1.224 or later.

**The guided setup starts, then fails its organization checks.**
This happens when `claude self-hosted-runner setup` runs with only an API key or a third-party model provider. Sign in with `claude auth login`, using an account that holds an Owner role.

**The host has an SSH key, yet the test repository won't clone.**
The runner clones the repository's `https://` URL, so an SSH key alone doesn't suffice. Test with a public repository, or with one that the host can already clone over HTTPS without a credential prompt. Cloning over SSH requires rewriting git URLs.

**The runner is no longer running after the guided setup.**
The setup's final step can stop the runner that it started; exiting before that step leaves it running. Claude Code v2.1.341 or later offers to start a stopped runner again, so accept the offer. On earlier versions, start it by following `./runner-setup/CHEAT-SHEET.md`.